**Q: We're a biotech company, and I'd assumed ToolUniverse was purely for university labs. Does it have a place in drug development?**

It does. Pharmaceutical and biotech companies are among the intended users of the ToolUniverse integration for Claude, which is a desktop extension in the Claude Desktop App. A company can use it to streamline drug development pipelines, enhance target identification, improve compound design and optimization, and run virtual drug screening. It can also accelerate report generation, along with target assessment, de-risking, and validation. The available resources include DrugBank for drugs and drug targets, OpenTargets for target-disease associations, and ADMET-AI for drug property prediction.